`/skills`, `/terminal-setup` and `/context` are Claude Code slash commands that changed in version 2.1.121. `/skills` gained a type-to-filter search box for finding a skill in long lists without scrolling. `/terminal-setup` now enables iTerm2's "Applications in terminal may access clipboard" setting so that `/copy` works, including from tmux. In VS Code, `/context` opens a native token usage dialog.